By default, the annotated git tag for a Claude Code plugin release carries the text `<name> <version>`, for example `formatter 1.0.0`. You can supply your own wording without typing the version number, because the placeholder `%s` represents the version wherever it appears in the text. The option that accepts this custom annotation is `--message <msg>` on `claude plugin tag`, with `-m` as its short form.

```bash
claude plugin tag -m "formatter release %s"
```